Sofia keeps all her project secrets in a `.env` file, as she does for her web apps. She added her Anthropic key there, started her new TypeScript agent, and found that it acted as though no key existed. She has checked the spelling three times.

The spelling is not the problem. The Claude Agent SDK reads the API key from the environment of the process that runs the agent, and it doesn't load `.env` files automatically. A key that sits only in that file never reaches the SDK unless something loads it.

Sofia can keep the file and load it herself, for example with the `dotenv` package, making sure that this happens before her code calls the SDK. Alternatively, she can set the variable in the shell where she runs the agent, which on macOS or Linux looks like this:

```bash
export ANTHROPIC_API_KEY=your-api-key
```